To route Claude Code's traffic through a company proxy, first check the proxy type, because a SOCKS proxy is unsupported. For a supported proxy, Claude Code follows the standard environment variables. The preferred choice is an HTTPS proxy, set before launch with `export HTTPS_PROXY=https://proxy.example.com:8080`. Where HTTPS isn't available, the fallback is `export HTTP_PROXY=http://proxy.example.com:8080`. In short, reach for `HTTPS_PROXY` first and `HTTP_PROXY` second.